**Typing a local session in TypeScript without over-promising**

A type declaration for Compliance API local sessions (Claude Enterprise conversations that run on users' machines) should admit every value the API can send.

```typescript
interface LocalSession {
  id: string;
  organization_uuid: string;
  workspace_id: string | null;
  user: { id: string; email_address: string | null };
  product_surface: string | null;
  created_at: string;
  updated_at: string;
  [extra: string]: unknown;
}

function groupByUser(sessions: LocalSession[]) {
  const groups = new Map<string, LocalSession[]>();
  for (const s of sessions) {
    groups.set(s.user.id, [...(groups.get(s.user.id) ?? []), s]);
  }
  return groups;
}
```

**`user.id` is non-nullable.** It is always set and survives account deletion, which makes it the right grouping key. `email_address` turns `null` when the account has been deleted or the user has left every organization the key can read; grouping on it would merge unrelated people under `null`.

**`workspace_id` is nullable.** Sessions that were not associated with a workspace report `null`.

**`product_surface` is an open string.** A closed union with a throwing default branch would fail when a new product surface ships. Unrecognized values should pass through as received, and the index signature lets unexpected fields be ignored.

The set has grown before. The API started recording `office_agents/google_docs`, `office_agents/google_sheets`, and `office_agents/google_slides` on October 5, 2026. A Google add-in session last active on or before that date can still show plain `office_agents`.

**`product_surface` must be overwritten on refresh.** It derives from the session's most recent activity, so an older Google Docs session changes from `office_agents` to `office_agents/google_docs` when the user works in it again. Code that saves the value once and never updates it keeps the stale label.